**Q: Does the A/B testing skill in the Klaviyo Skills – Automations.app plugin only handle email campaigns? I want to test a form.**

No, it is not limited to campaigns. The listing for Klaviyo Skills – Automations.app, a plugin in the Claude plugin marketplace, describes `klaviyo-ab-testing` as covering Klaviyo campaign, flow, or form tests, so a form test is within its scope. The skill serves two stages of the work: designing the test and interpreting it. The listing says it does this "with a clear hypothesis and decision rule," meaning a stated expectation of what the test should show and a rule for deciding what to do with the result.